**Q: I'm estimating sprint work for a move to Claude Fable 5.2. Does it matter which Opus version each repo runs today, or is the job the same size everywhere?**

The starting version matters, because older Opus code needs more preparation. Anthropic sorts the extra migration steps into four groups, and a repo applies every group that includes its current model:

| Current model | Extra groups that apply |
|---|---|
| Claude Opus 4.8 | None |
| Claude Opus 4.7 | "4.7 or earlier" |
| Claude Opus 4.6 | "4.7" and "4.6 or earlier" |
| Claude Opus 4.5 | "4.7", "4.6" and "4.5 or earlier" |
| Claude Opus 4.1 or earlier | All four |

These groups come on top of the shared work. Every repo in the table also handles the changes from Claude Opus 4.8 and the Claude Opus 5 migration checklist.